`getMeetingUsage`, from the partner-built Zoom plugin's "Minutes Calculation for Billing" guide, returns one object describing a past Zoom meeting. The object includes the topic, the start and end times, `hostMinutes`, a rounded `totalParticipantMinutes` and `participantCount`. It also carries a `participants` list in which every entry gives a name, an email taken from `user_email`, and a duration in minutes.

```javascript
return {
  meetingId: meetingId,
  topic: meeting.data.topic,
  startTime: meeting.data.start_time,
  endTime: meeting.data.end_time,
  hostMinutes: meeting.data.duration, // Meeting duration in minutes
  totalParticipantMinutes: Math.round(totalParticipantMinutes),
  participantCount: participants.data.participants.length,
  participants: participantMinutes
};
```